"Building with Claude Code: Inside Notion's AI development workflow" describes, on its claude.com page, how Notion's engineering teams were using Claude Code at the time of the webinar. The page says that those teams deployed Claude Code across their organization, with the purpose of accelerating development workflows. This deployment is one of the key stories of the on-demand session.